**Configure the seat pool** is a tenant-level Readiness check in the Claude for Government tenant admin portal. When unfinished, it means no billing account has a seat pool yet, so the **Seats** page has no seats on Anthropic-managed tiers for the tenant administrator to distribute. Anthropic configures the pool. Even without it, organizations can still give their users seats on any self-managed seat tiers they create themselves.